**Memo: how often our crawler should update Claude**

Our site crawler runs as an async tool on the Claude API: the call gets a first running result at once, and more results follow later. The crawler emits a line per page, and the question was whether to forward each line.

We shouldn't. A progress update is a late `tool_result` on the original `tool_use_id` with `"status": "running"`, and every one costs a request plus a response from Claude. The loop should buffer whatever arrives between requests and flush it as a single block:

```json
{
  "type": "tool_result",
  "tool_use_id": "toolu_01",
  "content": "Job 31: still crawling, 300 of 950 pages so far. 404 on /pricing",
  "status": "running"
}
```

Each block says the crawl is ongoing and holds only unsent output, plus the job ID.

One case pauses the flush. When we drop a response from `messages`, because it was empty or `max_tokens` cut it off inside a tool call, our last `user` message is still the final one. New results go into it, and it has room for only one result per call. If it holds nothing for the crawl, we simply add the block. If it holds the crawl's first running result, where output doesn't belong, we leave that block alone and save the buffer for the final result. When that is too slow, we resend the request and deliver the buffer as a late result after Claude responds.

An empty buffer at the end doesn't excuse us from a final result. We send `Job 31 has finished.`, because a `completed` result with no `content` is valid but might prompt Claude to call its `wait` tool for more.